An engineering director at a robotics company had an arrangement under which Anthropic retains nothing from his developers' coding sessions. When the research team picked up the Claude Science desktop app, he told them the same deal surely applied to their experiments.

He had to correct that message. Zero data retention isn't available for the Claude Science desktop app. A Claude Code zero-data-retention arrangement covers Claude Code sessions and doesn't extend to Claude Science, even inside the same organization. For Team and Enterprise organizations, the app's requests to Claude are kept as model-call logs under Anthropic's commercial data retention policy, and requests to Covered Models are retained for 30 days.

The desktop app is closed now, with access having ended on December 16, 2026 (January 8, 2027 for Enterprise), and Claude Science is in Claude.